**Usage covered by the seat price stays outside the limit**

On Anthropic-managed seat tiers in Claude for Government, the seat price pays for usage and nothing comes out of the billing account, the tenant's pool of credit. Such usage therefore does not move an organization closer to its 5-hour or 7-day dollar limit. Only activity on self-managed seat tiers, which does draw from the balance, counts toward that limit, known as a spend cap.